`loop: for await (const event of stream)` is the iteration a TypeScript client uses to read a Claude Managed Agents (beta) session while dynamic workflow runs progress. Two awaited calls precede it, `events.stream` and then `events.send` with the task text, and a `switch (event.type)` fills its body. The label is required because `break` without one exits only the `switch`.

```typescript
const stream = await client.beta.sessions.events.stream(session.id);
await client.beta.sessions.events.send(session.id, {
  events: [{ type: "user.message", content: [{ type: "text", text: task }] }],
});
loop: for await (const event of stream) {
  switch (event.type) {
    case "session.status_terminated":
      break loop;
  }
}
```